The `temporality` axis in the clinical-note-extract skill, from Anthropic's anthropics/healthcare repository, is one of three independent axes that describe how a clinical finding relates to the patient. Its values are `current`, which is the default, `historical` and `hypothetical`. Past or resolved findings, signalled by phrases such as "history of", "prior" or "s/p", are `historical`. A finding that is conditional, anticipated, monitored for, the target of prophylaxis or a rule-out is `hypothetical`.